Trial sites are expected to keep inspection-ready study files, and they are subject to periodic audits by the sponsor's quality assurance department and to FDA inspections, either routine or for cause. Written procedures exist at two levels, with training on them required. The sponsor's standard operating procedures address every aspect of study conduct (monitoring, data management and safety reporting among them), and the site's address local work like informed consent, adverse event reporting and lab processing. Anthropic's clinical-trial-protocol skill, in the anthropics/healthcare GitHub repository, places these items under the quality assurance procedures of protocol Section 10.8.